**Customizing instrument-data-to-allotrope**

`instrument-data-to-allotrope`, a skill in Anthropic's bio-research plugin that converts lab instrument files to Allotrope Simple Model format, suggests three ways for an organization to customize it. The first is to modify the `references/` files so that they include the company's specific schemas or ontology mappings. The second is to use an MCP server to connect to the systems that define those schemas, such as a LIMS, a data catalog or a schema registry. The third is to extend the `scripts/` to handle proprietary instrument formats or internal data standards.